Window-cleaning crews get their daily routes from an assistant that checks for rain through a `get_weather` tool. The weather service keeps rejecting calls for a missing location, because the code fires the lookup as soon as Claude Opus 5's tool call appears in the stream.

The opening event of a streamed `tool_use` block in the Messages API identifies the call but holds no arguments:

```sse
event: content_block_start
data: {"type":"content_block_start","index":1,"content_block":{"type":"tool_use","id":"toolu_01T1x1fJ34qAmk2tNTrN7Up6","name":"get_weather","input":{}}}
```

The `id` (here prefixed `toolu_`) and `name` can be saved from this event. The `input` is an empty object. Arguments arrive afterward as `partial_json` strings in `input_json_delta` events for the same `index`. The code should join those strings, parse them at `content_block_stop`, and run the tool only when the stop reason is `tool_use`.